`present_suggestions` is the one tool in anthropics/commerce-agents that carries a turn's suggestion chips, up to four of them. No other payload has chips, whether it belongs to a built-in component or an extension. The model calls the tool in the same round as the turn's last component, or by itself when the turn has no component. When the user taps a chip, it is sent as the next user message. Under host approval, the merchant prompt says that no chip approves or applies.